**Q: How do I keep a valid Zoom token available to every route without repeating expiry checks in each handler?**

Use middleware. The SaaS OAuth guide in the partner-built Zoom plugin (Anthropic's knowledge-work-plugins repository) defines `zoomTokenMiddleware`, which loads the session's user and checks `token_expiry`. If the token is expired, it refreshes with the stored refresh token, saves the new tokens, and sets `req.zoomToken` to the new access token. Otherwise it decrypts the stored access token into `req.zoomToken`.

```javascript
const zoomTokenMiddleware = async (req, res, next) => {
  const user = await db.users.findByPk(req.session.userId);
  
  if (isTokenExpired(user.token_expiry)) {
    const newTokens = await refreshToken(user.zoom_refresh_token);
    await updateUserTokens(user.id, newTokens);
    req.zoomToken = newTokens.access_token;
  } else {
    req.zoomToken = decrypt(user.zoom_access_token);
  }
  
  next();
};
```